**An extra message that uses no iteration (Anthropic Ruby SDK)**

One kind of message passes through the Ruby SDK's beta tool runner without being counted against `max_iterations`. It needs no separate callback either, since your `#each_message` or `#each_streaming` block receives it, or `#next_message` hands it back, the same way as Claude's regular replies. That message is the compaction response, the summary produced after `#compact_before_next_turn` when the `compact-2026-09-04` beta is enabled.